**One chapter written over three requests**

A long chapter might start in the first request, pause, grow in the second, pause again, and finish in the third. The developer still receives it as a single complete `text` block in the third response's `content`, with the words from all three requests inside. No concatenation code is needed, because the Claude API assembles the block itself. This is how Resumable Messages (beta) works: a block that was interrupted is delivered only when finished, and it is delivered whole.